"Create-only" is the label for two fields of a Claude API message thread (beta): `system` and `tools`. They belong on the create request, the first request, marked `"thread": {"type": "create"}`, together with any `cache_control` breakpoints placed on them. The thread keeps their values for all later turns. A continue request that contains either field gets a 400 error, and setting the field to `null` doesn't avoid it. The key has to be absent from the request body.